# Which Claude export do you need? A decision guide

Claude has several ways to get data out, and the right one depends on your plan, your role and what you want.

**You use Claude on your own, on a Free, Pro, Max, or Ultra plan.** The organization export isn't available to you. Follow the individual process, "Export your Claude data," at `https://support.claude.com/en/articles/9450526`.

**You are the Primary Owner of a Team or Enterprise plan and want the organization's conversations and user data.** Run the organization data export. It covers both kinds of data, and no other role has access to it.

**You are an Enterprise Primary Owner and want audit logs.** These have their own export process. See "How to access audit logs" at `https://support.claude.com/en/articles/9970975-how-to-access-audit-logs`.

**You are an Owner or Primary Owner, and people in your organization want copies of their own chats.** An export of the whole organization isn't needed. Open Organization settings > Data and privacy, find "Data management," and switch on "Allow members to export their own data." Both Owners and Primary Owners can change this setting, which makes it different from the organization export.

**You are the Primary Owner and want a personal export.** The personal "Export data" button is not shown to Primary Owners, and turning on "Allow members to export their own data" doesn't change that. The Primary Owner's route is the full organization export, found under Organization settings > Data and privacy.